`betaFeaturesEnabled` was a managed configuration key added to third-party (3P) deployments in Claude Desktop v1.13576.0 on 2026-06-16. Setting it to false disabled every beta feature in the deployment, the Chat tab included. Claude Desktop v1.14271.0 deprecated the key on 2026-06-18 and pointed administrators to the per-feature keys `chatTabEnabled` and `chatAdvancedFileAnalysisEnabled` instead. That later release also made the Beta label in the Setup window informational only.